Someone who wants tools in Claude for earnings analysis, initiating coverage reports and research workflows can find them grouped in a single marketplace plugin. All three belong to equity research, the study of companies and their stocks, and the plugin is named after that field: Equity Research. Its entry in the Claude plugin marketplace is at claude.com/marketplace/plugins/equity-research.